A graduate student on Claude Pro works in one endless chat, uploads the same three papers each evening, and dislikes how much she pays beyond her subscription. Those charges are usage credits, pay-as-you-go usage that begins after a Pro, Max, or Ultra plan's included limits run out. Four habits help control the cost.

She can use included usage first: Pro has a session limit, so intensive work is best planned around the five-hour usage windows. This tip holds only for plans with a session limit; verified Ultra accounts have none. A fresh conversation for each new topic keeps the context window small. Papers that she references often belong in project knowledge instead of being re-uploaded. Finally, she can start with a conservative monthly spending cap and adjust it to her needs.